A list of at-risk renewals tells a team where the trouble is, while a save plan says what to do next and who does it. Claude Cowork can deliver both in the same renewal risk audit. To get the plan alongside the red/yellow/green scores, add "for every red, suggest the next action and who runs it" to the audit prompt.